**Q: Some of our people say Claude Desktop asks them to apply settings every single time they open it. We're on Claude for Government. Can I just tell everyone to click Allow and move on?**

Don't tell them to approve it blindly. Each user should check the Gateway base URL and select **Allow** only if that address is on your agency's Claude for Government host.

To get rid of the repeated prompt across your fleet, deliver the bootstrap address machine-wide. The bootstrap address is the value that points Claude Desktop at Claude for Government instead of claude.ai, and machine-wide delivery stops the app from asking at every launch.